**Q: Which Claude Desktop admin keys control Artifacts, Design and Slides, and do devices need v7 to read them?**

Claude Desktop v7.37095.0 (2026-11-24) added four keys to the configuration reference, all marked Beta:

- `artifactsEnabled` (boolean): Allow Artifacts
- `artifactsDesignSystemPlugins` (string array): Design systems
- `artifactsDesignEnabled` (boolean): Allow Design
- `artifactsSlidesEnabled` (boolean): Allow Slides

Devices do not need v7.37095.0 to read them, because the keys were new only to the reference. Versions from 4.16336.0 already read the three boolean keys, `artifactsEnabled`, `artifactsDesignEnabled` and `artifactsSlidesEnabled`. Versions from 5.11492.0 already read `artifactsDesignSystemPlugins`.